**Q: How do I let developers use a few extra connectors in Claude Code, but not anything they like? Claude for Government.**

Use **Member-added connectors**, found on the **Connectors** card under **Integrations** on the admin portal's **Config** page. It decides which connectors members can use in Claude Code beyond web search and the ones administrators add. There are three choices: **None** (the default), **Only these**, which comes with an **Allowed connectors** list, and **Any connector**. For your case, pick **Only these** and fill in the list. The setting applies to Claude Code and to Claude Desktop 2.2553.0 or later; earlier Desktop versions ignore it. It takes effect only once your agency has the **Claude Code** section on the Config page.